**When I give ultrareview a PR number, how does the cloud sandbox get the code, and whose GitHub access does it use?**

In PR mode, such as `/code-review ultra 1234`, Claude Code's ultrareview doesn't upload your working tree. The cloud sandbox clones the pull request directly from `github.com`.

For the clone, it uses the GitHub account connected to your Claude account, so that GitHub account must have read access to the repository. To make the connection, run this in Claude Code:

```text
/web-setup
```

The `/web-setup` command connects your GitHub CLI login to your Claude account. PR mode works only for repositories on `github.com`, and ultrareview as a whole is a research preview that requires a claude.ai sign-in.